**Running tools on a thread you already have**

When a conversation is already under way in the SDK helper for Claude API message threads (a beta in which later turns upload only new messages), the beta tool runner can work on that same thread. Ask the helper for the runner. Go does so with `thread.NewToolRunner(tools)` and C# with `thread.ToolRunner(tools)`. PHP calls `$thread->toolRunner()`, TypeScript and Java call `thread.toolRunner()`, Ruby writes `thread.tool_runner`, and Python writes `thread.tool_runner()`.